An organization that once opted out of global routing on Claude Platform still has its API requests served from US-based infrastructure, without editing code or taking any step. Pricing for legacy models did not change as a result of the move to the new controls. The behavior persists because an automatic migration gave the organization's workspaces a US-only allow list and a US fallback geography: `allowed_inference_geos: ["us"]` and `default_inference_geo: "us"`.